A widower in his eighties holds a large position in his former employer's shares, bought long ago at a low price. His advisor's draft plan trims the position, and she wonders whether Claude would drop that row, or push it, because of the client's age.

The portfolio-rebalance-review skill in Anthropic's Claude for Financial Advisors plugin tells it to do neither. Where the draft plan sells from a concentrated position with a large embedded gain, Claude is to place a note beside that row saying the sale realizes the gain and forfeits any step-up in basis at death. The note is there for the advisor to weigh against the client's circumstances.

The skill also sets a limit: Claude must never estimate the client's holding horizon or health, and must never let either one decide whether a row is drafted.